A data engineer named Wen has one Claude Code skill for reviewing tricky database migrations and another for tidying commit messages. She wants the model to work at a different level of effort for each, without resetting anything by hand every time.

Two releases supplied the pieces. Claude Code 2.1.76 (March 14, 2026) added the `/effort` slash command, which sets the model effort level. Claude Code 2.1.80 (March 19, 2026) then added `effort` frontmatter, a field in the metadata block at the top of a skill or slash command file, which overrides the effort level when that skill or command is invoked. Wen adds an `effort` field to each skill's frontmatter.

Version 2.1.80 also improved `/effort` to show what auto currently resolves to, matching the status bar indicator, so she can see which level auto has picked.